**Letting an agent re-read code without a shell**

Verifying a finding means looking at the actual lines again, which calls for opening files and searching them rather than running commands. The April 22, 2026 Claude Cookbook tutorial on vulnerability detection, written with the Claude Agent SDK in Python, sets this up by listing `Read` and `Grep` as allowed tools and putting `Bash` on the disallowed list. `TARGET_DIR` is the folder holding the code under review, and `ENGAGEMENT_CONTEXT` states the ground rules of the assessment. These settings form the triage step's options:

```python
MODEL_NAME = "claude-opus-4-7"
triage_options = ClaudeAgentOptions(
    model=MODEL_NAME,
    cwd=str(TARGET_DIR),
    system_prompt={"type": "preset", "preset": "claude_code", "append": ENGAGEMENT_CONTEXT},
    allowed_tools=["Read", "Grep"],
    disallowed_tools=["Bash"],
)
```